A marketing coordinator at a regional bicycle retailer knows what the owner wants: more service bookings before summer. His trouble is the distance between that goal and finished material. Wording alone leaves him with hours of arranging pages and checking that everything looks like the same brand.

The Intuit Mailchimp plugin in the Claude marketplace is described as covering that gap. According to its listing, the user provides business goals, and the plugin generates "a data-backed omnichannel strategy with ready-to-use layouts, not just the text." Omnichannel means that the plan spans several marketing channels. The listing claims that this takes a user from goals to campaigns in seconds, ensures brand consistency and saves hours of manual work. For the coordinator, the input is the goal itself, more service bookings before summer, and the promised output includes layouts along with the copy.